**Recurring API checks and Postman Monitors**

Checking an API on a recurring basis involves several jobs: setting the checks up, running a Postman Monitor or diagnosing one, and adjusting the schedule it follows. When the APIs are private, they can be reached through a self-hosted runner. The Postman plugin on the Claude marketplace at claude.com covers these jobs, reusing the assertions from a collection, in a component listed as `api-monitoring`.